Mailing addresses, practice locations, legal business names, state licensing information, NUCC healthcare provider taxonomy classifications and optional health information exchange endpoints are among the details that US providers report about themselves in NPPES enrollment records. NPPES is the National Plan and Provider Enumeration System of CMS. Claude reaches this self-reported data through the NPI Registry connector, and a state licensing board remains the place to confirm an active license.